**How to read a launch review memo in the default format**

When the plugin config sets no house format, the launch-review skill of the product-legal plugin (in Anthropic's claude-for-legal GitHub repository) has Claude use a default memo template. It can be read in this order.

1. **Confirm what was reviewed.** Under the work-product header, the title block gives the review date, launch date, reviewer, and links to the PRD and ticket.
2. **Read the Bottom line.** A single paragraph says whether the feature can ship and what has to happen beforehand. It ends in one call out of four: Clear to ship, Ship with conditions, Blocked pending X, or Needs escalation.
3. **Go through Findings by category.** Categories noted as skipped sit at the bottom. Look for the sentence "This doesn't match any pattern in the calibration — needs a human call." It marks a novel finding, one absent from the company's calibration table of what usually blocks a launch.
4. **Check Action items.** The table uses this shape:

```markdown
| # | Item | Owner | Due | Blocking? |
|---|---|---|---|---|
| 1 | [specific] | [PM/eng/legal] | [date] | Yes/No |
```

5. **Read Escalations and Notes for next time.** The notes record patterns from this launch that should update the calibration table.
6. **Act on the Citation check.** It cautions that the cases, statutes, regulations and enforcement actions in the memo are AI-generated and unverified against a primary source. Before a citation supports a launch decision, look it up in a legal research tool such as Westlaw, CourtListener or the firm's platform, and confirm its accuracy, good law status and current enforcement posture. Begin with citations tagged `verify`, since their fabrication risk is higher.